**`inference_geo` in self-hosted Claude Managed Agents**

`inference_geo` is an agent field that pins the region where inference runs. Its name is `inferenceGeo` in the Java and PHP SDKs and `InferenceGeo` in the C# and Go SDKs. On a self-hosted Claude Managed Agents server, the field works only when `inference.provider` is `anthropic`, the Claude API. A server that uses `bedrock`, `vertex`, `foundry` or `gateway` refuses any request that sets the field.